An equity research associate named Hana spends her mornings switching between a data provider's website and her valuation workbook, copying figures across one at a time. She also retypes the same multi-step instructions whenever she asks an assistant to do a recurring task.

Claude for Excel, the Excel add-in for Pro, Max, Team, and Enterprise plans, has a feature for each chore. Connectors pull external context into the workbook, and they include S&P Global, LSEG, and Daloopa, so Hana can bring in outside information while she stays in Excel. Skills are reusable task recipes, and Claude for Excel applies them automatically while she works. The automatic behavior covers Skills that are enabled, so the recipe for her recurring task needs to be enabled first.